**Flaky integration test: link a customer, call Claude immediately, and occasionally get 403 `user_profile_billing_not_authorized` while status shows `connected`. Race condition?**

It likely is. With Claude Platform OAuth linked billing (beta), a new connection between a customer's organization and your user profile usually works at once, but it can take about 10 seconds after the code exchange. That explains why most runs pass.

When the status reads `connected` and the refusal comes that early, wait until about 10 seconds have passed since the exchange, then send the request one more time. This window is an exception, since repeating a `403` normally doesn't help while its cause lasts. If the second try fails, check whether you're using an earlier connection's access token.